A university IT administrator named Grace is writing a script that creates Zoom accounts for new staff, places them in groups and deactivates them when they leave. She expects a long list of separate permissions for reading, writing and deleting.

For Zoom's SCIM endpoints, the list has one entry. The partner-built Zoom plugin for Claude in anthropics/knowledge-work-plugins includes a granular OAuth scopes reference, which maps each Zoom API endpoint to the permission strings it uses. According to that reference, every listed SCIM endpoint uses the same scope:

```
scim2:admin
```

On the Group side, that covers creating, listing, getting, updating and deleting a group. On the User side, it covers creating, listing, getting, updating, deactivating and deleting a user. Grace's onboarding and offboarding steps through SCIM therefore all rest on `scim2:admin`, with no read-only or write-only variant listed.